**Worked example: warning a user about rate limits with the Python Agent SDK**

A chat interface built on the Python Agent SDK should tell its user when a rate limit is close, and should stop sending work once the limit is reached. The SDK supports this with `RateLimitEvent`, a message emitted whenever the rate limit status changes, for instance on a move from `"allowed"` to `"allowed_warning"`.

The event has three fields: `uuid`, `session_id`, and `rate_limit_info`. The last is a `RateLimitInfo` object describing the current state. This handler, with imports omitted, branches on its `status` and returns whether the application should back off:

```python
def should_back_off(event: RateLimitEvent) -> bool:
    info = event.rate_limit_info

    if info.status == "allowed_warning":
        if info.utilization is not None:
            print(f"Warning: {info.utilization:.0%} of the limit is used")
        else:
            print("Warning: approaching the rate limit")
        return False

    if info.status == "rejected":
        print("Limit hit. Window resets at (Unix time):", info.resets_at)
        return True

    return False
```

`status` has the type `RateLimitStatus` and takes three values. `"allowed_warning"` means the limit is approaching, `"rejected"` means it was hit, and `"allowed"` is the third value, which falls through to the final line.

Suppose an event arrives with `status="allowed_warning"` and `utilization=0.8`. Utilization is the consumed fraction on a scale from 0.0 to 1.0, so the handler prints 80%. The `None` check is needed because `utilization` is optional and defaults to `None`. So does `resets_at`, the Unix timestamp at which the window resets. Anything the CLI sent that the dataclass doesn't model is still reachable through `info.raw`, the full raw dict.